**Q: I ran the capture check for Claude Desktop and got some lines back, but I'm not sure how to read them. What do they tell me?**

Look at how each line begins. After you send the test prompt from Claude Desktop on third-party (3P), this search goes through the logs stored by your OpenTelemetry Collector:

```bash
grep -rohE '(prompt|tool_input)"[^}]*laptop1-capture-check' \
  /var/log/claude-otlp | sort -u
```

A line that starts with `prompt` shows that the `userPrompts` category is on, so the device sends what people type. A line that starts with `tool_input` shows that the `toolDetails` category is on, so the device sends the inputs of Claude's tools. Both are content categories of the `otlpContentCapture` key.